When an engineer leaves a project team, you may want them out of the matching Claude Enterprise (claude.ai) group. The Admin API request for that names both the group and the person: `DELETE /v1/organizations/rbac_groups/{rbac_group_id}/members/{user_id}`. Their replacement joins through a `POST`, and the current roster comes back from a `GET`, both sent to the group members path `/v1/organizations/rbac_groups/{rbac_group_id}/members`.